**Questions and answers on the Zoom plugin's Meeting SDK triage intake**

*What is it?*
"Meeting SDK Triage Intake (What to Ask First)" is a reference file shipped with the Zoom plugin, a partner-built Claude plugin hosted on GitHub in anthropics/knowledge-work-plugins. By its own description, it is the fastest way to get from a vague "Meeting SDK isn't working" question to an answer.

*Why ask a web developer which view they use?*
The web Meeting SDK comes as Client View (CDN) and Component View (npm). The two have different APIs and different limits on customization, so the intake says to ask explicitly.

*What counts as a UI/customization issue?*
The examples given are "hide meeting info", "hide passcode/invite URL" and "remove buttons".

*And a media issue?*
That category covers "no audio/video", "screen share problems" and "performance/cpu".

*Which values should the developer paste?*
The intake requests exact values and formats for `meetingNumber`, `passcode` / `password`, `userName` and `sdkKey`. For `meetingNumber`, the expected format is digits only.

*Is everything safe to paste as it stands?*
No. The intake says to redact secrets when sharing these inputs. It does mark `sdkKey` as OK to share.